Before counting on a policy to block requests in Claude Duet, an Enterprise organization should try the policy out in Claude Duet itself. The advice applies because Claude Duet is among the places where the organization's policy check runs. That check, which lets a compliance team inspect prompts and enforce rules before they reach Claude, is the inference hooks feature for Enterprise plans.